**Q: The release notes say only types changed in the Claude TypeScript SDK v1, yet my `StoredMessage` interface broke. What do I replace it with?**

The type change is what broke it. `Anthropic.MessageParam` used to be one interface; in `@anthropic-ai/sdk` v1 it is the union `UserMessageParam | AssistantMessageParam | SystemMessageParam`. TypeScript doesn't let an interface extend a union or a class implement one, so both patterns fail.

When your records can hold any role, switch to a type alias with an intersection:

```typescript
// Before
interface StoredMessage extends Anthropic.MessageParam {
  id: string;
}

// After
type StoredMessage = Anthropic.MessageParam & { id: string };
```

When the records only ever hold one role, or you need a class with `implements`, name that role's type, such as `UserMessageParam`, instead of the union.